**If I block a host in a Claude Tag bundle, Claude can't reach it by any route, right?**

No, a block has gaps. The setting is called a domain entry, and it is one of the things that a Claude Tag bundle can hold. A domain entry does one of two jobs: it lets Claude reach a service that needs no credential, such as a status page, or it blocks requests to a host.

A block entry doesn't cover every request. Claude's fetch tool and plain HTTP requests follow the environment's network access instead, so check that setting too when you want a host out of reach. You can manage domain entries with the Claude Tag API, which is in beta for organizations on a Claude Enterprise plan.